`claude-sonnet-4-6` is the model ID that selects Claude Sonnet 4.6 on the Claude API. The same string identifies the model on Microsoft Foundry, on Claude Platform on AWS, and on Claude Models on Google Cloud in both its Google managed and Anthropic managed forms. Amazon Bedrock (`bedrock-runtime`) is the exception, since it uses a Bedrock-style ID.